`call-recap`, one of the skills in the RingCentral plugin for Claude, finds a specific recent call and recaps it. The search covers the authenticated RingEX Phone user's own call history, meaning the calls of the person who is signed in. A recap from this skill includes AI notes, excerpts from the transcript and an indication of whether the call was recorded.